# Exercise: write a typed Python helper that answers browser calls

**Setting.** You are using the beta browser toolset in Anthropic's Python SDK with your own loop instead of the tool runner. `browser` is your driver, a subclass of `BetaAbstractBrowserToolset20260801`, and `calls` lists the turn's `tool_use` blocks for that driver.

**Task.** Write a function that takes both and returns the `user` message for Claude. Calls after the first failure must be answered but never run. Annotate it with SDK types.

**Solution.**

```python
from anthropic.types.beta import BetaMessageParam, BetaToolResultBlockParam

NOT_EXECUTED = "Not executed: an earlier action in this turn failed."


def answer_calls(browser, calls) -> BetaMessageParam:
    results: list[BetaToolResultBlockParam] = []
    failed = False
    for call in calls:
        if failed:
            results.append(
                {
                    "type": "tool_result",
                    "tool_use_id": call.id,
                    "toolset_name": call.toolset_name,
                    "content": NOT_EXECUTED,
                    "is_error": True,
                }
            )
            continue
        result = browser.tool_result(call)
        failed = bool(result.get("is_error"))
        results.append(result)
    return {"role": "user", "content": results}
```

**Discussion.** Both types come from `anthropic.types.beta`. `BetaMessageParam` describes an entry in the conversation, and `BetaToolResultBlockParam` describes one answer. A TypeScript version would use `Anthropic.Beta.BetaMessageParam` and `Anthropic.Beta.BetaToolResultBlockParam`, plus `Anthropic.Beta.BetaToolUseBlock` for the calls.

The skipped answer has five keys. Two are copied from the call (`tool_use_id` from `call.id`, and `toolset_name`), and three are fixed (`type`, `content` and `is_error`).

Because `failed` is a local variable, calling the helper once per turn resets it automatically. The TypeScript test for the same condition is `result.is_error === true`.

One exception escapes this function. `tool_result` doesn't catch `ToolsetUsageError`, which the SDK raises for problems such as a configuration error, so it reaches the caller.